# Claude Code 2.1.339, environment by environment

The effects of Claude Code 2.1.339 depend on the operating system, the cloud provider and the kind of code being run.

On every platform, the binaries are now compiled ahead of time. They pay no attention to `BUN_INSPECT`, and they ignore most flags in `BUN_OPTIONS`.

Linux and macOS share one requirement, a stack limit of 540 KB or more.

Linux has further startup conditions. Claude Code may fail to start in any of these three situations:

- The system has `vm.overcommit_memory=2`.
- `ulimit -d` is set to certain values under 7 GB.
- It is running as x64 under Rosetta with its cache on.

For macOS, the change concerns computer use. That feature now requires macOS 14 or later, and it refuses any app on the Claude desktop app's denied apps list.

Among cloud providers, Bedrock, Vertex and Foundry gained Haiku 5.5 as a choice in `/model`.

Mods face a performance trade-off on whichever system they run. A mod's own code now executes without a JIT, meaning a just-in-time compiler, and heavy computation takes longer as a result. In the same release, mods received more capable model calls: `$.model.complete` and `$.model.stream` accept messages, tools and a `from` option, which picks up a conversation from its cached prefix.